**Answering a tool call before the result exists**

Some MCP tool calls start work whose outcome is not ready when the server responds. In that case a Model Context Protocol server can hand back an asynchronous handle for the `tools/call` request, and the client polls with that handle until it can retrieve the result. This pattern comes from the Tasks extension, specified in SEP-2663, a proposal created on 2026-04-27. Because that proposal is a finalized historical record, later revisions are found in the current specification and changelog.